**Misplaced `role: "system"` messages and kept thinking**

A `role: "system"` message placed before or between the kept turns, the turns that follow a compaction block, invalidates every kept thinking block that comes after it. This applies to the Claude API compaction beta (`compact-2026-09-04`) on models with preserved thinking, such as claude-sonnet-5-5. The correct position for such a message is directly after the new `user` message of the next request, which itself comes after the kept turns.